Kenji runs internal training at an engineering firm on Claude Enterprise, and his custom role lets him view the organization's libraries. He wants next month's onboarding session to cover the five plugins or skills that colleagues rely on most, but the list is long and he has been scrolling through it looking for large numbers.

The **Most users** option does that ordering for him. It is a **Sort** option, available to Team and Enterprise organizations on the **Inventory** tab of **Plugins & skills** in Claude's **Organization settings**, or on the **Plugins** page in the layout that has a **Library** group. Kenji opens that list, chooses **Most users** under **Sort**, and the organization's most-used plugins and skills come first. The **Users (30d)** column shows how many distinct people used each one in the last 30 days, so he can take his five from the top.